`awsRegion` is the named argument passed to `MantleClient` when the Anthropic PHP SDK connects to the Messages-API endpoint on Amazon Bedrock:

```php
use Anthropic\Bedrock\MantleClient;

$client = new MantleClient(awsRegion: 'us-east-1');
```

AWS credentials are not part of this call. The client reads them from the environment, and that step needs an additional package, installed with `composer require aws/aws-sdk-php`.